**How to start using Firebase from Claude Code**

This how-to covers the Firebase plugin found in the Claude plugin marketplace (claude.com/marketplace/plugins/firebase). The plugin is a Google Firebase MCP (Model Context Protocol) integration that links Claude Code straight to Google Firebase, so that backend building and management happen inside the developer's usual workflow.

**Step 1: Install the plugin.** After installation, Claude Code gains access to the Firebase tools automatically.

**Step 2: Set up services.** The plugin ships with built-in prompts, which are named prompts that can be used in addition to free-form requests. The one for setting up services is `firebase:init`.

**Step 3: Ask for things in plain language.** Users drive the tools by typing natural-language requests. The marketplace listing suggests these:

- "Query all users from my Firestore collection"
- "Show me the latest Cloud Functions logs"
- "Send a test notification via Cloud Messaging"
- "Get the Crashlytics issues from the last 24 hours"
- "Deploy my Firebase hosting configuration"

**Step 4: Deploy.** The built-in prompt `firebase:deploy` deploys resources. For hosting, the plain-language request "Deploy my Firebase hosting configuration" from the list above is another way to ask.

**Step 5: Look at crashes.** Crash data is reached through the built-in prompt `crashlytics:connect`. Its name begins with `crashlytics:`, whereas the setup and deployment prompts begin with `firebase:`.